# Glossary: terms that describe the status of Claude Managed Agents

**Cloud sandbox.** The isolated Linux container that one Claude Managed Agents session gets when its environment has `type: cloud`. Several sessions may point to one environment, and each still receives a separate container.

**Beta header.** A request header that opens experimental features and new model capabilities before they join the standard Claude API. The value that goes with cloud environments is `managed-agents-2026-04-01`.

**API support listing.** The statement of where an API runs, at what status and for which models. The Managed Agents API, which provides cloud sandboxes, has an identical entry on three platforms:

| Platform | Status | Models |
| --- | --- | --- |
| Claude API | Beta | All models |
| Claude Platform on AWS | Beta | All models |
| Claude Models on Google Cloud (Anthropic managed) | Beta | All models |

**Session.** One run of an agent in an environment. A session is a stateful resource, and for that reason its transcript stays stored until the developer deletes it.

**Zero data retention (ZDR).** A data-handling program for which Managed Agents does not qualify. Self-hosted Managed Agents under Legacy ZDR is the one exception.

**Self-hosted sandbox.** A sandbox that runs on the developer's own infrastructure instead of in a `type: cloud` environment.

**HIPAA eligibility.** The second data-handling status listed for Managed Agents. It reads "Not eligible" and extends to all Managed Agents sub-features. Cloud sandboxes are one part of Managed Agents, so they lack HIPAA eligibility as well.